A car-wash franchise wants each model call from its membership-support agent stamped with a site number and a test flag. The developer adds both as request headers, restarts the Docker Compose stack, and sees that `docker compose ps cma-server` never reports `healthy`.

On a self-hosted Claude Managed Agents server, such headers belong in `inference.headers`, a map of header name to value that the server attaches to every model call. It has no default and no environment variable, so it lives only in the settings file. The developer had typed `0042` and `true` bare. YAML doesn't read those unquoted values as text, and the server refuses to start on them. Every fixed value should be quoted, as in these entries of the map, whose header names the franchise chose:

```yaml
x-site: "0042"
x-test-run: "true"
```

After the fix, `docker compose restart cma-server` applies the change.